**`block.type` and reading text from a Claude API response**

`block.type` tells Python code what kind of content block it is looking at in `response.content`, the blocks returned by `client.messages.create` in the Anthropic Python library. A response may start with a thinking block, so the first block can't be assumed to be text. The Claude Cookbook recipe "Summarizing web page content with Claude Haiku," which calls `claude-haiku-5-5`, keeps only the blocks whose type is `"text"` and joins them:

```python
summary = "".join(block.text for block in response.content if block.type == "text")
print(summary)
```